A newer SDK may disagree with a call shape written in one of the workshop's stub comments. In that case the coding agent is supposed to report the mismatch rather than guess at a fix. The version the code was tested against is `anthropic==0.116.0`, as recorded in the AGENTS.md of Anthropic's Claude Managed Agents workshop "Ship Your First Managed Agent".